Seconds after a venue coordinator answers her event-planning agent's question about catering headcount, the session logs an error. The developer had assumed such errors only arrive mid-turn.

The app uses Claude Managed Agents (beta, header `managed-agents-2026-04-01`) with async tools, where the agent calls its tools from scripts. The log shows an `exhausted` error, meaning a `session.error` event whose `retry_status` has the type `exhausted`, raised from outside a model request. On the primary thread, this is the one kind of stop at which the next message ends scripts. It can also come while the server starts to run any thread again, including right after an answer or message.

The handler should expect the error at that moment too. The message-ends-scripts rule doesn't apply there. The thread goes idle instead, with `requires_action` if it was at `requires_action` and a call still waits, or otherwise with `retries_exhausted`.